When Claude Code halts during start-up after being handed a settings file, invalid JSON combined with a `sandbox` key is one known cause. It does not matter whether the key was written to switch the sandbox off, since start-up stops in that case too. Claude Code 2.1.323 brought in this check on November 12, 2026, for files supplied with `--settings`.